**Sending the beta through bedrock-runtime**

On Amazon Bedrock's bedrock-runtime, a request opts in to this beta from its body, by listing the beta name in `anthropic_beta`:

```json
"anthropic_beta": ["thinking-display-updates-2026-08-18"]
```

That value belongs to progress updates, Claude's short notes between tool calls on supported models such as Claude Sonnet 5.6. Besides Amazon Bedrock, the feature is in beta on the Claude API, Microsoft Foundry, Claude Platform on AWS, and both the Google managed and the Anthropic managed versions of Claude Models on Google Cloud.